# Troubleshooting: the wrong `MessageCreateParams` in the Anthropic C# SDK

**Symptom.** C# code that calls the Claude API through the Anthropic C# SDK builds a `MessageCreateParams`, but the object doesn't match the method that receives it. Alternatively, a file imports both message namespaces and it's unclear which type the name refers to:

```csharp
using Anthropic.Models.Messages;
using Anthropic.Models.Beta.Messages;
```

**Cause.** The name exists twice. `Anthropic.Models.Messages` defines one `MessageCreateParams`, and `Anthropic.Models.Beta.Messages` defines another. `Speed` is duplicated across the same two namespaces.

**Fix.** Look at the client path being called and take the type from the namespace that belongs to it:

| Call site | Namespace for its types |
|---|---|
| `client.Messages.*` | `Anthropic.Models.Messages` (non-beta) |
| `client.Beta.Messages.*` | `Anthropic.Models.Beta.Messages` (beta endpoint) |

If the file uses only one path, delete the other `using` line. If it uses both, write the full name at each use, for example `Anthropic.Models.Beta.Messages.MessageCreateParams` for a beta call.

**Telling which side the code is on.** Other type names give it away. `BetaMessage`, the `BetaTool*` classes, `BetaRequestMcpServerUrlDefinition` and the context-editing and compaction configs all belong to `Anthropic.Models.Beta.Messages`, so a request built from them goes through `client.Beta.Messages.*`.

**A related mix-up.** `Anthropic.Models.Beta` and `Anthropic.Models.Beta.Messages` are different namespaces. The shorter one holds shared beta constants, while the beta `MessageCreateParams` is in the longer one.